**Limits of `updated_at` and of enrollment data**

`updated_at` on a Claude Academy enrollment doesn't move as a member works through lessons unless the enrollment's status changes, so it shouldn't be used to measure activity. The SDKs spell it `UpdatedAt` in C# and Go, `updatedAt()` in Java and `updatedAt` in PHP. No other field of the Admin API's enrollment object fills the gap: scores, quiz attempts, time spent and progress through a course's lessons are all absent from it.